Two explanations for a run of leaking housings look equally good to a supplier quality lead. The records back both to the same degree, and she worries that a report without a winner will look unfinished.

In that position, the root-cause-capa skill in Anthropic's Claude for Manufacturing plugin tells Claude to present both candidates. It is not to break the tie artificially just to produce a cleaner-looking answer. The skill's reference on candidates and the 8D treats a stated tie as "a real finding", for two reasons: it says that the evidence on hand cannot separate the two candidate causes, and it names the test that would. Her report can therefore state that the two are level and point to the specific check to run next.